**Q: We run MCP tunnels, and I want to audit their whole lifecycle, especially anyone seeing the secret. What does the Compliance API give me?**

The feed at `GET /v1/compliance/activities` covers several parts of a tunnel's life. Creation and archiving are `tunnel_created` and `tunnel_archived`. Inner-TLS CA certificates being added or revoked are `tunnel_certificate_added` and `tunnel_certificate_revoked`. Access tokens for MCP tunnels are `tunnel_token_minted` when created and `tunnel_token_revoked` when revoked.

For your main concern, filter on `tunnel_token_revealed`. It records that the tunnel's Cloudflare connector secret was shown to the caller:

```
GET /v1/compliance/activities?activity_types[]=tunnel_token_revealed
```